A company that generates long training courses for factory staff uses several Claude models. Its developer wants very long outputs from bulk jobs and needs to know which models can go beyond their usual reply length.

On the Message Batches API, the `output-300k-2026-03-24` beta header raises maximum output to 300k tokens for these models:

- Claude Opus 5.5
- Claude Opus 5
- Claude Opus 4.8
- Claude Opus 4.7
- Claude Opus 4.6
- Claude Sonnet 5.5
- Claude Sonnet 5
- Claude Sonnet 4.6
- Claude Haiku 5.5

The developer picks a model from these nine, submits the course-writing jobs through the Message Batches API, and includes the beta header. The 300k figure applies to batches only. The synchronous Messages API has its own limit, which for Claude Opus 5 and Claude Haiku 5.5 is 128K tokens.